A platform engineer normally sends Claude Code cloud sessions from the CLI to one environment, but today a single job has to run in her company's self-hosted environment. She doesn't want to change her saved choice and then remember to change it back.

When she dispatches the session, she can pass this flag with the self-hosted environment's `ccpool_` ID:

```text
--environment <environment-id>
```

For that invocation, the flag overrides both her `/remote-env` pick (the CLI's saved environment choice) and the fallback Claude Code applies when there is no pick. It requires Claude Code v2.1.224 or later. One limit matters: Claude Code rejects Anthropic-hosted `env_` IDs passed to `--environment`. When she wants an Anthropic-hosted environment, `/remote-env` is the way to target it.